**Q: What is a "self-hosted environment" in Claude Code? Is it a separate product my developers would have to learn?**

It is a different place for Claude Code cloud sessions to execute. Cloud sessions, meaning sessions that run somewhere other than the developer's machine, execute on Anthropic's infrastructure by default. With a self-hosted environment, those same sessions execute on infrastructure your organization operates, inside your own network.

For developers, the experience is otherwise the same, apart from the documented limitations and known issues. For example, Claude Security and Code Review sessions don't route to self-hosted environments yet. The feature is in public beta on Team and Enterprise plans and is off by default.